**Compliance API time window: 30 days**

The Compliance API in Claude for Government serves the most recent 30 days of activity and nothing older. If a request sets a lower time bound, such as `since` or `created_at.gte` (the earliest event time to return), to a moment before that window, the API treats the bound as 30 days ago and returns audit events from there.